HIPAA readiness on Claude Platform on AWS is scoped to the entire organization, and it is not carried over from any other Anthropic organization. Enabling it in the Claude Console requires an organization without a Zero Data Retention (ZDR) arrangement. An organization that does have ZDR sets up a separate organization in another AWS account, and that separate organization needs an active private offer of its own.